Gaps keep appearing in one column of a monthly report at a company that makes a spreadsheet-formula assistant. The column says why each of Anthropic's investigation requests ended, and the developer fills it from JSON files in the company's storage bucket. For the blank rows, she has been guessing from upload dates.

Those files are Safety Case files from Enterprise Frontier Safeguards, a beta feature in which Anthropic asks a team to investigate a set of messages. A file can show `status.type` as `closed` with `status.reason` set to `null`, and that can happen even when Anthropic has the team's response.

On Claude Platform, the gap has a direct fix: the Safety Cases API never leaves the reason out. The report job can keep using the bucket file whenever `status.reason.type` is `responded`, and read the case through the Safety Cases API for each row where `status.reason` is `null`.